**Getting a failure instead of a shrunken image**

Some pipelines would rather see a request fail than have Claude work from a reduced copy of a picture, particularly when pixel coordinates are involved. By default, an image beyond a model's resolution limit is downscaled (1,568 px on the long edge for Claude Haiku 4.5), which may make lettering harder to read. Resizing or cropping beforehand is one remedy. The other is marking the image block, in its `transformations` field, with the setting below. Screenshots returned to the computer use and browser use toolsets are an exception that already produces an error.

```json
"oversized_image": "error"
```